### `getContextUsage({ detail: 'summary' })` in the TypeScript Agent SDK

`'summary'` is the non-default value of the `detail` argument on the TypeScript Agent SDK's `getContextUsage()` method. With it, Claude Code answers from the last response's usage and from local estimates. No token-count requests go out, and the numbers reported for each context category are approximate. Setting `detail` requires Agent SDK v0.3.257 or later.

```typescript
// q is the Query object that query() returned
const usage = await q.getContextUsage({ detail: 'summary' });
console.log(usage.categories);
```